**Decision Guide: Does the Movena Plugin Fit the Task?**

The Claude marketplace lists a plugin named Movena, whose purpose is to link Claude with Movena so that people at a gym can ask Claude questions. Three checks, all drawn from the plugin's marketplace listing, show whether it suits a given task.

**1. Is the goal to ask or to change?** The listing calls the Movena plugin read-only, meaning that it retrieves information and does not alter it. A staff member who wants to ask Claude about bookings has a task that fits. Someone who wants Claude to create or cancel a booking is asking for a change, which falls outside read-only access.

**2. Does the topic match the person's role?** For gym owners and staff, the listed subjects are leads, member check-ins, bookings and their gym. For gym members, the listed subject is their own training. An owner with a question about leads is within the described use, and so is a member with a question about how their own training is going.

**3. Has approval been given in Movena?** According to the listing, the plugin works only with the user's approval, and that approval is given in Movena. Without it, the condition for using the connection has not been met, whatever the question and whoever is asking.

A task that passes all three checks is a question rather than an edit, concerns a topic listed for that kind of user, and comes from someone who has approved the connection in Movena.